Activities that a linked Claude Console organization recorded under Enterprise Frontier Safeguards do not stay private to that organization forever. They can become readable, earlier entries included, by a key for the Claude Enterprise parent organization. At the same point, recording begins across all of the parent's linked organizations. The event that triggers both changes is the parent organization turning on the Compliance API.